**How to order a human answer through the Countersignatory plugin**

Countersignatory, a plugin in the Claude marketplace, lets an agent pay for a human's approval, verification or judgment. The plugin provides five tools, and three of them carry an order from price to answer. Neither quoting nor ordering requires an account or a key.

1. **Price the task.** Call `countersignatory_quote`. The call is free and read-only.
2. **Create the order.** Call `countersignatory_place_order`. The order it creates is unpaid, and the response offers two ways to pay. An agent that has a wallet can use the x402 payment request, which is paid in USDC on Base. A person can use the card checkout link.
3. **Wait for the responder.** The responder is the human who answers the task. Either the answer arrives within the deadline, or the order is refunded in full, automatically.
4. **Collect the result.** Call `countersignatory_get_order`, which returns the status of the order and the answer.

The remaining two tools sit outside this sequence. `countersignatory_spot_index` shows the going rate for every market, and `countersignatory_register_interest` records demand for markets that are not yet live. Together with `countersignatory_quote`, `countersignatory_place_order` and `countersignatory_get_order`, they make up the plugin's full set of five tools.